Keeping a human in the loop during hiring is the job monday.com mapped to its Hiring Coordinator agent, which updates all stakeholders throughout the process. Three other AI agents share the HR workflow that claude.com described in August 2026 as "From job post to hire." Scoring applications, surfacing top candidates, and sending rejections fall to the Resume Screener; scheduling and confirmations to the Interview Scheduler; and automatic collection of structured interviewer feedback to the Feedback Manager.